"No requests at all? The map clearly loaded," a developer mutters. Her bike-share operations assistant, built on `claude-opus-5`, connected to a browser where the station map had been open since morning, and its first look at the traffic log came back blank.

The blank result is expected in that setup. In the browser use tool (`browser_toolset_20260801`), the optional members `read_network` and `read_console`, both off by default, report a tab's requests and console entries only from the moment the application's browser automation attached to that tab. Whatever the map fetched or logged earlier has no entry to return. An empty result from a tab that was already open is therefore no evidence that the tab had no traffic.

Each read also covers only what accumulated since the previous read of the same tab.